**Q: A regulator changed a rule last week and I'm trying to work out what it means for our written policies. Can Claude for Legal compare the two? And how would I see which issues we flagged earlier but never resolved?**

A: The regulatory-legal plugin in Anthropic's Claude for Legal repository has a command for each job. `/regulatory-legal:policy-diff` diffs a regulatory change against your policy library. For the outstanding items, `/regulatory-legal:gaps` opens the gaps tracker, which shows what has been flagged and not closed. The names differ on that second one: the command is `gaps`, while the skill it runs is called gap-surfacer. As with every output from these plugins, the results are drafts for attorney review and are not legal advice.